In a university lab, Priya supports an older machine that nobody has updated in a while. A launch command there fails with `unknown option`, pointing at a flag she is sure the subcommand supports.

The command has a global flag first, then the `remote-control` verb, then one of Remote Control's own flags. Before Claude Code v2.1.248, `claude remote-control` didn't accept its own flags when a global flag came first, and the command failed with an `unknown option` error.

Priya removes the global flag from before the verb and keeps Remote Control's own options after it; `claude remote-control --help` lists them. Current Claude Code treats a leading global flag differently: it ignores harmless ones such as `--verbose` or `--model`, and refuses to start, naming the flag, for ones such as `--settings` or `--permission-mode`.